**From manual prompt to triggered job: how the Design play matures**

In Stage 2: Design of Anthropic's AI-native SDLC playbook (August 2026), Claude turns an accepted `intent.md` (a proto-spec of an idea) into `spec.md` (a requirements and design spec). The playbook describes an order in which this pass becomes more automated.

**Before starting.** The organization needs an `intent.md` file and its brand, security, compliance and UX policies written as skills. It also needs a product owner who has Claude access, and that person needs no engineering skill.

**First, by hand.** The product owner opens a session with the organization's skills available and attaches the `intent.md`. The prompt points at the file, names the constraints and demands flagged concerns.

**Second, as a command.** The prompt is codified as an organization-level slash command.

**Third, as a trigger.** Acceptance of the `intent.md` starts the pass. A non-interactive job fires on the merge, runs with the organization's skills loaded, and commits `spec.md` as a pull request. From then on, the review is the product owner's first involvement.

**At every point in this sequence.** The product owner's job is to review the spec, not to write it. A human teammate always decides whether the spec and intent progress to build. The product owner makes that call and consults a technical lead for anything the organization classes as higher risk. Accepting the spec is what starts the plan mode play in Stage 3: Build.

The playbook calls front-end work the clearest example of the Design stage. After the intent is accepted, the product owner uses it to mock up the design in Claude Design (beta), iterates on the mock, and exports it to Claude Code to build.